**Q: I've collected a spreadsheet of sample prompts for my Claude summarizer. That counts as an eval, right?**

It counts as one part of three. An eval for a Claude-powered application consists of:

1. **A set of input examples.** Your spreadsheet covers this.
2. **A way to run the app against each input.** This piece is called the runner, and it is usually a plain Python script.
3. **A way to grade each output.** This decides how well each summary did.

Without the runner you have no outputs, and without grading you have outputs but no score. The `/claude-api build-eval` command in the `claude-api` skill works through all three parts with you, and it asks for your explicit approval of the inputs and the grading method.